**I run operations at a small charity and someone mentioned an Anthropic webinar about Cowork. How long is it, what actually happens in it, and should I prepare anything?**

The webinar is called "Cowork for Nonprofits." It runs one hour and is available on demand. Cowork is what Anthropic describes as Claude you can hand work off to, rather than only chat with. During the session, the presenters build a real nonprofit deliverable live with Cowork and then put it on a schedule, so that the next month's version is ready before anyone asks for it. As for preparation, Anthropic invites attendees to come with a report that their team rebuilds every month, with the aim that they leave knowing how Cowork can build that report for them.